`response_type`, `redirect_uri` and `scope` are three of the parameters that accompany client authentication in a Claude Platform OAuth (beta) pushed authorization request (PAR) for a billing connection. `response_type` is always `code`. `redirect_uri` can be up to 2,048 characters long and must exactly match a redirect URI registered for the app. `scope` is `billing:attribution` or `billing:attribution offline_access`. This fragment shows only those three:

```json
{
  "response_type": "code",
  "redirect_uri": "YOUR_REGISTERED_REDIRECT_URI",
  "scope": "billing:attribution offline_access"
}
```